Some upgrade checks apply only to projects using a particular feature of the `anthropic` Python SDK. Going from 0.x to 1.x, two such features stand out. A project whose tool runner does client-side compaction is identified by the string `compaction_control`. A project with Bedrock clients might be depending on the old region fallback, and its clients are located through the constructor calls `AnthropicBedrock(` and `AsyncAnthropicBedrock(`.